`budget` is an optional field on the Claude Managed Agents session create call, and it places a hard ceiling on the session's spend at public list rates. The create call is the only place where it can be introduced: trying to add a budget to a session that was created without one returns a 400. Removal works in one direction too, because a removed budget can never be re-added. A session that must remain capped should have its cap changed.